**Q: How many tools does the Elastic plugin give Claude? Any pattern to the names?**

The Elastic Cloud Serverless plugin in the Claude marketplace lists 21 tools, and their names fall into two groups by prefix. Fourteen begin with `platform_core_`, for example `platform_core_search` and `platform_core_list_indices`. The remaining seven begin with `platform_workflows_`, for example `platform_workflows_get_workflow` and `platform_workflows_validate_workflow`. The prefix alone won't tell you where every workflow-related tool sits: several `platform_core_` tools also have "workflow" in their names, such as `platform_core_execute_workflow`. The total is 14 core tools plus 7 workflows tools.